**Prompt variety in Agent Skills evals**

Test prompts in an Agent Skills eval (a structured evaluation of a skill's output) should differ from each other in phrasing, level of detail and formality. Some should be casual, like "hey can you clean up this csv". Others should be precise, like "Parse the CSV at data/input.csv, drop rows where column B is null, and write the result to data/output.csv". A set that mixes these styles helps show whether the skill works reliably across varied prompts.